**`computer_20251124` (Claude API, beta Messages API)**

`computer_20251124` is a version of the computer use tool in the beta Messages API, which is called with `POST /v1/messages`. Its schema object is `BetaToolComputerUse20251124`. A definition sets `type` to `"computer_20251124"` and `name` to `"computer"`, and it must also give two numbers for the display: `display_height_px` and `display_width_px`. The dimensions below are example values.

```json
{
  "type": "computer_20251124",
  "name": "computer",
  "display_height_px": 768,
  "display_width_px": 1024
}
```